**Q: To download a file with the Claude API's beta Files API, I just call `GET /v1/files/{file_id}`, correct?**

No, that path is missing a segment. The Download File operation of the beta Files API is a `GET` request to `/v1/files/{file_id}/content`, where `{file_id}` stands for the ID of the file being downloaded:

```
GET /v1/files/{file_id}/content
```

The request in the question, `GET /v1/files/{file_id}`, is the Get File Metadata operation. Both operations use the `GET` method and both identify a file by ID, so the trailing `/content` is the part that makes the request a download in the beta Files API.